**curl works on my laptop, so why does MCP Registry login return 401?**

*I can fetch `/.well-known/mcp-registry-auth` from my machine and the proof record is right there. That proves the endpoint is fine, doesn't it? `mcp-publisher login http` still says `token exchange failed with status 401`.*

It proves only that your machine can reach the file. During HTTP verification, the official MCP Registry (currently in preview) makes its own fetch, and the hosted Registry runs on Google Cloud. A WAF or bot-management rule, a geo-block, or an IP allowlist that excludes Google Cloud ranges can stop that request while yours succeeds. Read the login error, which carries the Registry's own fetch failure, such as `dial tcp <ip>:443: i/o timeout`. Then let plain HTTPS clients through for that path, serve it without redirects, and retry.